Each morning, someone at a tenant-communications product opens a web page and looks for a green light on a property manager that the team flagged for Anthropic's review. None ever appears.

The Claude Console has no approval indicator for Enterprise Frontier Safeguards (EFS). For a marked user profile, it shows **Pending** or **Rejected**, and it shows nothing once Anthropic approves. An approval is visible through the API: `GET /v1/user_profiles/{id}` returns the profile, and `programs.efs` holds the result. With the Python SDK, where `profile_id` is the user profile ID stored with the customer record:

```python
client = anthropic.Anthropic()

profile = client.user_profiles.retrieve(profile_id)

print(profile.programs)
```

A `programs.efs.status` of `active` is the approval that the team was looking for. They continue once the `storage` and `human_review_exemption` features are `active` too.